A backend developer at a logistics firm maintains an MCP server built on v1 of `@modelcontextprotocol/sdk` and has to add a new capability, but she is unsure which pieces go where. The Node/TypeScript MCP Server Implementation Guide in the mcp-builder skill of Anthropic's anthropics/skills repository shows a complete registration as one call with three arguments: the tool's name, a config object, and an async handler. The config object holds `title`, `description`, `inputSchema` and `annotations`. The guide's sample is a made-up tool named `example_search_users`, shortened here:

```typescript
server.registerTool(
  "example_search_users",
  {
    title: "Search Example Users",
    description: `Search for users in the Example system by name, email, or team.`,
    inputSchema: UserSearchInputSchema,
    annotations: {
      readOnlyHint: true,
      destructiveHint: false,
      idempotentHint: true,
      openWorldHint: true
    }
  },
  async (params: UserSearchInput) => {
    // handler logic
  }
);
```

The guide covers v1 only and sends new servers to its v2 counterpart, so it fits her existing project.